# Design note: storing invite records from the Claude API

An internal tool sends invitations through Create Invite, the Claude API's beta organization endpoint `POST /v1/organizations/invites`, and saves each `BetaOrganizationInvite` object that comes back. This note sets out how the stored record should treat the fields that vary in shape.

**State.** The `status` column is an enumeration with four members, matching the API: `"accepted"`, `"deleted"`, `"expired"` and `"pending"`.

**Times.** All timestamps arrive as RFC 3339 datetime strings, such as `2024-10-30T23:58:27.427722Z`. `invited_at` is the moment the invite was created, and `expires_at` is the moment it expires. `accepted_at` holds the time of acceptance or null, so its column must be nullable.

**Sender.** `created_by` is not always a person. It records whichever party sent the invite: a User, a service account, an API key or Anthropic. The tool should branch on the kind of actor before reading an ID, since the ID field differs:

| Sender | `type` | ID field |
|---|---|---|
| User | `"user_actor"` | `user_id` |
| API key | `"api_actor"` | `api_key_id` |

Service accounts, Admin API keys and Anthropic each have an actor object of their own, so the branch needs more than these two cases. It also needs a null case, for invites whose sender isn't recorded.

**Groups.** `rbac_group_ids` is an array of strings. For Claude Enterprise organizations it carries the IDs of the RBAC (role-based access control) groups that the user receives on accepting. An invite without groups has `[]` in this field, which the tool stores as an empty list.